**Where the federation rule for an MCP tunnel comes from**

To authenticate through Workload Identity Federation, the setup component for Claude Platform MCP tunnels (research preview) needs a federation rule ID (`fdrl_...`) and your organization ID, so note both down. How you prepare the rule depends on who creates the tunnel. If you leave tunnel creation to the setup component, go to `platform.claude.com/keys/workload-identity`, the Workload identity page of the Claude Console, and create the rule there. If you create the tunnel yourself in the Console, turn on **Set up programmatic access** at that moment.